An independent event planner wants an assistant to help organize a conference, using the contracts and schedules on his laptop. He is ready to hand over the first job but is unsure what to prepare, and he is a little wary of software that changes files for him.

Claude Cowork, in which Claude reads and edits files and produces real outputs, fits the work. Setup involves three things: a working folder, connectors, and a permission mode. For the planner, the natural working folder is the one that holds the conference material, and he sets up the connectors and permission mode alongside it.

His caution is appropriate, because Cowork acts on his behalf. Safe-working habits should accompany the setup, such as reviewing Claude's plans and reviewing its outputs. The Claude Academy course "Introduction to Claude Cowork" teaches both the setup and these habits.